**Intake form: recording a failed summary for Claude fine-tuning**

Reviewers at a legal operations group could use a form like this one to turn a weak Claude summary into a training example. Fine-tuning means training Claude on a custom dataset, and it is currently offered only through Amazon Bedrock. The form's layout is the group's own convention, not a file format required by any platform.

**Field 1: Type of error.** Fine-tuning starts by gathering cases in which Claude's summary was inadequate. Mark what applies:

- A critical legal detail is missing, such as a renewal deadline.
- The context was misunderstood, such as a draft proposal described as an agreed term.
- The legal terminology is inappropriate.
- Another problem (describe it).

**Field 2: Original legal document.** Attach the document that was summarized.

**Field 3: Corrected summary.** Write the summary as it should have read. A form that only describes the flaw is incomplete. The dataset should hold the original documents alongside the corrected summaries, since that pairing teaches Claude the behavior the group wants.

**What happens to completed forms.** The problematic examples are compiled into the dataset on which the model is retrained.

**When to stop submitting forms.** Submission stays open after the first fine-tuned model is in use. Treating fine-tuning as a single event is a mistake: new examples of underperformance can be added for as long as Claude generates summaries. Over time, this continuous feedback loop produces a model that is highly specialized for the group's legal summarization tasks.